**A stalled hook is not a gate**

Do not rely on a hung Claude Code hook to hold back a tool call. When a `command`, `http` or `mcp_tool` hook on `PreToolUse` runs out of time, the normal permission flow takes over, unless the hook's failure is one that blocks the action. Agent SDK callback hooks do block the call once they pass their timeout, and Code Mode handles these timeouts in its own way. For the three hook types above, the setting that turns a timeout into a block is shown below (v2.1.295 or later; v2.1.328 or later for `mcp_tool`).

```json
"onFailure": "block"
```